**Briefing: How the Slop Test Identifies Machine-Written and Mass-Sent Email**

**What it is.** The Slop Test lives at `reference/slop_test.md` in the outreach-composer skill of Anthropic's small-business plugin, in the GitHub repository anthropics/knowledge-work-plugins. Claude is told to run each outreach draft through it before showing the draft to the business owner. Its premise is that certain patterns make copy read as machine-written, and that owners recognize them at once from their own crowded inboxes.

**Signs in the structure.** The file names five structural tells, meaning features of a message's shape that give away generated text.

- Three neat parallel bullets. Real people write one thing or a messy list, and the file calls perfectly balanced trios "a generation artifact."
- A sentence restating the one before it. Generated copy pads and owners do not.
- Paragraphs that are all the same length. The file says, "Real writing is lumpy."
- Em dashes everywhere. Owners use commas and periods, and the file remarks that a message with three em dashes "was not written by a contractor between jobs."
- A closing that sums up what was just said. In a 90-word email the file counts this as filler by definition.

**Signs of a mass send.** Two of the test's fast checks look for mail that was not written for its recipient. One asks whether the message could go to another company after changing two words. If it could, the file calls it a template with a merge field and not personalization. The other looks for an opening compliment about the prospect's business and has Claude delete it. "I've been following your work and I'm impressed by what you're building" is singled out as the most recognizable cold-email opener, which signals a mass send because everyone uses it.